**Conflict resolution in `EnvironmentWorker` memory sync**

`EnvironmentWorker`, the SDK worker for self-hosted Claude Managed Agents (beta) sandboxes, settles memory conflicts in favor of the store. A conflict arises when the agent modifies a memory file that has also been modified remotely since the previous sync. At the next sync the worker retains the store's version, replaces the local file with it and writes a warning to its log. The agent's `write` or `edit` call succeeds as usual and no error is delivered to it. Recovery consists of the agent reading the file again and re-applying the change.